# Downloading a file's content with the Claude API

The Files API, which is in beta on the Claude API, includes a method named Download File. It is an HTTP GET request to `/v1/files/{file_id}/content`, and it retrieves the content of a single file.

## The path parameter

A path parameter is a value written into the URL itself. Download File has exactly one: `file_id`, a string holding the ID of the File. It sits between `/v1/files/` and the final `/content` segment, so the URL alone says which file is wanted.

## The headers

Three request headers are defined for the method, and each of them is optional:

| Header | Type |
|---|---|
| `anthropic-version` | string |
| `anthropic-beta` | array of `AnthropicBeta` |
| `anthropic-workspace-id` | string |

Only `anthropic-beta` takes an array. The other two each carry one string.

## A complete request

Against the Claude API at `api.anthropic.com`, the API key is sent as a bearer token in the `Authorization` header. With the file's ID in the shell variable `FILE_ID` and the key in `ANTHROPIC_API_KEY`, the curl command is:

```bash
curl https://api.anthropic.com/v1/files/$FILE_ID/content \
    -H 'anthropic-version: 2026-10-21' \
    -H "Authorization: Bearer $ANTHROPIC_API_KEY"
```

The shell substitutes `$FILE_ID` into the position of `{file_id}`. Of the three optional headers, this request sets only `anthropic-version`, with the value `2026-10-21`, and leaves out `anthropic-beta` and `anthropic-workspace-id`.